More than 3 assumptions scored 4 or 5 is one sign of trouble in a research plan, on a scale where 1 means very likely and 5 means very unlikely. Level 5 assumptions that lie over 2 years out are another, and so is a schedule that leaves the riskiest assumptions until the end. These count and timing checks are listed as warning signs in Risk Assessment and Assumption Analysis, Skill 2 of the scientific-problem-selection skill in Anthropic's bio-research plugin.